Someone who wants to share something they built in Claude while using a phone will find that Claude for iOS and Claude for Android offer no way to change sharing settings. That step happens in Claude on the web or Claude Desktop. Until the creator takes it, no one else has access, because private-to-you is the starting state of every Claude artifact, including ones made in a chat, from a template, or in Claude Code.